Two things were bothering Ines, who maintains her team's Claude Code setup: every prompt paused for seconds, and a field in a custom agent file seemed to do nothing. She had been disabling hooks one at a time to find the slow one.

Claude Code 2.1.296 (October 9, 2026) improved `--debug` output for both problems:

```
claude --debug
```

For custom agent files, the output names unrecognized frontmatter fields and gives a hint for likely typos, so a misspelled key shows up by name. For hooks, command hooks on tool calls, prompts, SessionStart and Stop log their command, plugin, outcome and duration when they finish. Ines sends a prompt, compares the logged durations, and sees which command is slow and which plugin it came from.